The "Fast Decision Tree" in the Zoom plugin's Rivet SDK runbook, part of `anthropics/knowledge-work-plugins`, maps symptoms in a `@zoom/rivet` app to causes. Its first branch covers the case where the API works but events fail. The runbook attributes that to a wrong endpoint URL, port or path, the expected path being `/zoom/events`, or to a bad webhook token.